A developer on a marketing team built an agent that drafts a weekly changelog. At the moment she collects Claude's text reply and saves it to disk with her own script, and she would like the agent to produce the file directly.

Her agent uses the Claude Agent SDK for Python (package `claude-agent-sdk`), where the `Write` tool puts text into a file. The tool takes exactly two inputs, both strings:

- `file_path`: the absolute path of the file to write
- `content`: the text to write into it

A call for her changelog has this shape:

```python
{
    "file_path": "/home/dana/site/CHANGELOG.md",
    "content": "## This week\n- Faster checkout page\n",
}
```

Because `file_path` is defined as an absolute path, the example spells out the full location from the root directory rather than only `CHANGELOG.md`.